Devon handles marketing for a bicycle retailer and already has product images and videos ready. He would like to start ads on several platforms by typing a request in chat.

The AdWhispr Ads plugin for Claude supports this after a one-time setup. The user connects their own Meta, Google, or TikTok ad account once via OAuth, an authorization method for linking accounts. From then on, complete campaigns can be launched from chat. The available types are Google Search, Performance Max, TikTok video, and Meta single-image or carousel ads from the user's own creative library. Devon could connect the retailer's Meta account, then ask Claude for a carousel ad built from his library. According to the plugin's listing, every campaign is created paused, with a preview-and-confirm step, so it does not spend until he explicitly resumes it.